**Q: My peers report on different calendars, and for one of them I only have the prior year's figures. How does the competitive-analysis skill want Claude to handle that, and what does it expect on sourcing?**

The content checks in the skill's quality checklist cover both points. In the competitive-analysis skill of the Market Researcher plugin, from Anthropic's financial-services repository, Claude is told to confirm before finishing that all metrics come from the same fiscal period or are flagged if they do not. Your prior-year company can stay in the comparison, but the mismatch has to be marked. On sourcing, the rule reads "Every number has a citation," and it applies to every figure in the competitive analysis deck.